Teachers using a Ruby quiz-making app wait while Claude composes thirty questions and hands them to a save-quiz tool. The developer wants those questions visible as they are written, but the app's loop over `stream.text` is meant for text pieces, and the questions travel as tool input.

In the Anthropic Ruby SDK, tool input arrives as fragments among the stream's events. On a new stream from `client.messages.stream` created with `tools:`, `stream.each` yields the raw events plus helper events. The helper event to pick out is `Anthropic::Streaming::InputJsonEvent`, whose `partial_json` holds one fragment:

```ruby
stream.each do |event|
  print(event.partial_json) if event.is_a?(Anthropic::Streaming::InputJsonEvent)
end
```

The `is_a?` check skips every other event, so only the growing tool input prints. For saving the quiz afterwards, the parsed input is in the `:tool_use` blocks of `stream.accumulated_message.content`.